**Q: Odd one. In the Claude Console, my old saved prompt has temperature 0, but a fresh prompt starts at 1. I never changed a setting, so what happened?**

The default changed on February 24, 2025. Before then, new prompts in the Claude Console started with a temperature of 0. Anthropic moved that default to 1 so that it would be consistent with the default temperature in the Claude API.

Only new prompts were affected. Existing saved prompts were left unchanged, which explains why one created under the old default still shows 0. If you compare results from an older prompt and a newer one, check the temperature on each, since they may differ.